Reporting that a test suite passed, after a Claude Managed Agents session requested it through a custom tool, requires saying which request is being answered and what the output was. PHP code gives the `agent.custom_tool_use` event's `id` as `'customToolUseID'` and wraps the text in a block inside `'content'`. The third key, `'type'`, is `'user.custom_tool_result'`. Requests with `evaluated_permission` set to `deny` get no such event, and those set to `ask` need confirmation before the tool runs.

```php
$client->beta->sessions->events->send($session->id, events: [[
    'type' => 'user.custom_tool_result',
    'customToolUseID' => $event->id,
    'content' => [['type' => 'text', 'text' => 'All 42 tests passed.']],
]]);
```